Musa Bailey, a field engineer who flies most weeks, judges a travel plugin by how much it offers for flights specifically. Before connecting anything to Claude he wants to read the actual tool names, a tool being one named action that a plugin makes available.

The tools listed for the Tineo plugin in the Claude marketplace include these seven flight-related ones:

```
flight_booking_link
flight_quickadd
flight_quickadd_lookup
flight_route_lookup
flight_status_for_segment
get_flight_airport_conditions
get_flight_change_history
```

They sit alongside what Tineo says Claude can do once connected, such as searching flights, checking flight status and adding or editing itinerary items. One name should be read together with Tineo's stated limit. Although `flight_booking_link` mentions booking, changes update the Tineo itinerary and do not book, cancel or change reservations with travel providers or charge his card. Musa also needs a Tineo account.